**Decision guide: which questions the Granted plugin says it can answer**

A nonprofit looking for funding can check its questions against what Granted, a plugin in the Claude marketplace at claude.com/marketplace/plugins/granted, claims to offer. The plugin's tagline is "Discover every grant opportunity in existence," and each capability described below is a claim from its listing.

**If the organization keeps seeing only the big programs.** Granted's listing says most databases cover those, and that Granted additionally surfaces the long tail: smaller opportunities such as niche state grants, small family foundations and hyper-local opportunities. It attributes the fact that nonprofits never find these to the lack of any single database that indexes them all.

**If the question is about a foundation.** The listing offers research on 133,000 US foundations, including their IRS 990 financials and their key officers.

**If the question is about who wins federal money.** Granted says users can analyze 7 million federal award records to see who is actually winning.

Adding Granted to Claude brings five tools: `search_grants`, `get_grant`, `search_funders`, `get_funder` and `get_past_winners`. The marketplace page has an "Add to Claude" link.